Marisol leads talent acquisition at a logistics company, and her team's hiring records all live in Greenhouse. She wants to ask questions about those records in ordinary sentences and have Claude make changes too, without clicking through screens for each one.

The Greenhouse listing in the Claude marketplace presents what she needs: the official Greenhouse MCP server, a connector that links Claude to an entire Greenhouse recruiting workspace. According to the listing, it offers more than 150 tools to search, analyze and update hiring data in plain language. Because the connection spans the whole workspace, Marisol can both read and edit data through Claude. To start, she opens the listing at claude.com/marketplace/plugins/greenhouse-connector and selects "Add to Claude".